**Sharing one event handler between primary and child streams**

A handler written for the primary stream of a Claude Managed Agents (beta) multiagent session needs adjusting before it reads a subagent's thread stream. Cross-thread message events are named from the viewpoint of the stream being read. The coordinator's stream logs a delegation as outgoing, while the child's stream logs that very message as incoming. A rule equating an incoming message with a completed subagent would trigger on the child stream when the assignment arrives. The outgoing form is `agent.thread_message_sent` and the incoming form is `agent.thread_message_received`.